Overnight, a bot at a gym-booking startup merges any dependency update whose first number stays the same. The developer who set the rule assumed that such updates can never break the class-recommendation feature, which calls Claude from Python.

That assumption is slightly too strong for the Anthropic Python SDK, the `anthropic` package. It generally follows SemVer (Semantic Versioning 2.0.0, the major.minor.patch numbering convention), but certain backward-incompatible changes may be released as minor versions. There are three kinds: changes that only affect static types without breaking runtime behavior, changes to internals that are technically public but not intended or documented for external use, and changes not expected to impact the vast majority of users in practice.

The bot should therefore merge a minor `anthropic` update only after the app's tests and type checks pass against it.